**Constrain with examples** is the name Anthropic gives to one of its prompting techniques for consistent Claude output. The developer writes out a specimen of the response they want and places it in the prompt, so that Claude has a concrete pattern to follow. According to Anthropic's guidance, this works better than abstract instructions about format. One exception applies: when the goal is JSON that follows a schema, the structured outputs feature is the recommended tool, unless the task needs more flexibility than a schema allows.